Before writing any code, Tomás, who runs IT for a mid-sized accounting office, wants to know which permissions his Zoom chat app must request. He hopes to find one permission that covers all chat features.

According to the Team Chat reference in the Zoom plugin from anthropics/knowledge-work-plugins, he should not assume that. These permissions are called scopes, and the reference says that in the Zoom Team Chat API scope names are defined per operation and frequently use granular scope names. Its endpoint tables list method, path, summary and operation ID, but no scopes.

The reference directs developers to check the API Hub operation page for the exact scopes before implementation. If Tomás plans to call `createChannel` and `joinChannel`, he opens the Zoom API Hub page for each of those operations and notes the scopes listed there before he builds.